**Q: My accountant likes to recompute everything herself. If I hand her a workbook from the report-builder skill, can she see the underlying figures, or only the totals?**

She can see the underlying figures. The XLSX workbook from report-builder, a skill in Anthropic's small-business plugin, ends with a Raw data tab. The skill's output template says this tab holds everything pulled, unmodified, so that the business owner or their accountant can check the math.

It comes after the Summary tab and the tabs for each metric group. The template also calls for a footer row on each tab that names where the data came from and gives the pull timestamp.